**Q: I'm implementing MCP client credentials support from scratch and need the binding requirements, not an overview. What should I read?**

Read the full technical specification of the Model Context Protocol (MCP) OAuth Client Credentials extension, which contains the normative requirements. It lives in the `ext-auth` repository (github.com/modelcontextprotocol/ext-auth) at this path:

```text
specification/stable/oauth-client-credentials/2026-07-28/oauth-client-credentials.mdx
```

The extension, identified as `io.modelcontextprotocol/oauth-client-credentials`, covers machine-to-machine authentication, where a client gets an access token without a user approving access in a browser. Two IETF standards sit underneath it: RFC 6749, section 4.4, defines the Client Credentials Grant, and RFC 7523 specifies the JWT assertion format. The same repository also has source code and reference implementations to read alongside the specification.